# Event Routing and Payload Fields in the Zoom Plugin's Webhook Example

Among the partner-built plugins in Anthropic's knowledge-work-plugins GitHub repository is a Zoom plugin whose rest-api skill includes webhook-server.md. That file presents a production-ready Express.js server that receives Zoom webhook events, with CRC (Challenge-Response Check) validation and HMAC signature verification, and it names the webhooks skill as the place for comprehensive webhook documentation. Its event handling has two layers, a router and a set of handlers.

The router, `handleEvent(event, payload)`, is a switch statement over five Zoom event names: `meeting.created`, `meeting.started`, `meeting.ended`, `meeting.participant_joined` and `recording.completed`. Anything else reaches the default case, which logs `Unhandled event:` followed by the event name.

Handlers find their data under `payload.object`, and the fields vary by event. The handler for `meeting.started` reads `id`, `uuid`, `topic` and `start_time`. The one for `meeting.ended` reads `id`, `uuid` and `topic` as well, but takes `duration`, in minutes, in place of the start time. For `meeting.participant_joined` the handler pulls out a `participant` object and logs its `user_name`.

```javascript
function handleMeetingEnded(payload) {
  const { id, uuid, topic, duration } = payload.object;
  console.log(`Meeting ended: ${topic} (Duration: ${duration}min)`);
}

function handleParticipantJoined(payload) {
  const { participant } = payload.object;
  console.log(`Participant joined: ${participant.user_name}`);
}
```

The `recording.completed` handler works on a list. It reads the `recording_files` array from `payload.object`, and each entry has a `file_type`, a `download_url` and an `id`. The handler logs each file and leaves the download call commented out, referring to recording-pipeline.md for how to download the recordings.